A café manager needs to give a barista five extra hours on this week's pay. The barista already has 40 hours entered, and the manager wants to be sure the result is 45.

The connector notes in Anthropic's small-business plugin warn that values in Gusto's `update_payroll` replace what is there:

```
hours: "45"
```

That sets the hours to 45; it does not add 45. So the plugin tells Claude to call `get_payroll` first, always, then compute the total from the current value and show the change as "40 → 45" before calling. The other staff are unaffected, because the call is a partial update: omitted employees and lines are left alone. The edit also does not pay anyone. `update_payroll` cannot submit a payroll. Submitting is the job of `run_payroll`, which the small-business plugin never calls.